**What turns an external OIDC identity into an Anthropic token**

With workload identity federation in the Claude API, an identity that comes from outside Anthropic over OIDC (OpenID Connect) is bound to Anthropic by an authorization rule. Match conditions on the rule are evaluated, and an OAuth access token is minted for the resolved target, limited to one workspace where the rule is enabled. The API models this authorization rule as the `FederationRule` object, whose IDs start with `fdrl_`.